**Q: I added meeting transcripts to the Microsoft 365 connector's permissions and now nobody can sign in from Claude Desktop. Our tenant lets users consent for themselves, so why would it break?**

User consent doesn't cover that permission. `OnlineMeetingTranscript.Read.All`, which lets Claude read meeting transcripts, always requires the **Grant admin consent** step in Microsoft Entra, regardless of your tenant's user-consent policy. The same is true of `ChannelMessage.Read.All`. Until that step is done, sign-in fails for every member when either permission is requested, and selecting one under **Access** on the Microsoft 365 card of the Claude for Government Config page is what makes Claude Desktop request it.

Have your Entra administrator add the permission under **API permissions** on the app registration, select **Grant admin consent for {your tenant name}**, and confirm.